A user of an interior design chatbot changes her mind about a color, and the saved preferences need one line corrected while everything else stays intact. The memory tool on the Claude API, which stores files across conversations through a handler that the application implements, has the `str_replace` command for this kind of edit. It takes `path`, the text to find in `old_str`, and the replacement in `new_str`:

```json
{
  "command": "str_replace",
  "path": "/memories/preferences.txt",
  "old_str": "Favorite color: blue",
  "new_str": "Favorite color: green"
}
```

`new_str` is optional. A call that omits it asks the handler to delete `old_str` and put nothing in its place, so the handler must not treat the missing field as a malformed request.

After a successful edit, the handler returns `"The memory file has been edited."` and follows it with a line-numbered snippet of the edited file.